**Q: My boss just wants one number, escape to quote request. What do we lose in Claude for Manufacturing if we report only that?**

You lose sight of the part that the chain improves. The supplier-escape-to-alternate-source skill in Anthropic's Claude for Manufacturing plugin splits the window at `determination_made_at`, the time when the supplier-caused flag is raised. Without that stamp, the skill explains, the two segments collapse into a single number. The second segment, the dead time the chain actually eliminates, then disappears behind an investigation that legitimately takes weeks. The skill gives an illustration: with segments, cutting the handoff from two weeks to two days shows up even while the investigation still takes a week. One blended figure would hide which half moved.